Three steps stand between a test and the label "passing" in Anthropic's example conventions for a long-running Claude Code agent. The test is first run against the live app, for instance by taking a Playwright screenshot or something equivalent. Claude then uses the Read tool to open the screenshot or console log that came out, and finally confirms that the evidence shows what it should. The CLAUDE.md in the GitHub repository anthropics/cwc-long-running-agents names this requirement "Proof before passing".